**Classifying and assessing AI use in Claude for Legal**

A proposed AI use case can be classified against the user's registry with `/ai-governance-legal:use-case-triage`, which runs the AI Use Case Triager. For an AI impact assessment (AIA) that spans the regimes in scope, the command is `/ai-governance-legal:aia-generation`, and the agent is the AI Impact Assessor. Anthropic's Claude for Legal groups the two in its `ai-governance-legal` plugin, whose outputs are drafts for an attorney to review.